**Q: What's the difference between Claude making an artifact and Claude making a file? They sound like the same thing to me.**

They are separate features, and the practical difference is where you use the result. An artifact is an output such as a dashboard, deck or document that opens and updates right in Claude, in a window beside the conversation, and you share it by link.

Claude's file creation hands you a file to download and open in other apps. It produces Word documents, Excel spreadsheets, PowerPoint presentations and PDF files.

If you want to keep refining the work inside Claude and send people a link, ask for an artifact. If you need an Excel spreadsheet to open in another app, file creation is the fit.